**Printing the available MCP tool names (Python)**

To print which MCP (Model Context Protocol) tools a Claude Agent SDK session has, watch the message stream for the init message and keep the names that begin with `mcp__`. Python identifies it as a `SystemMessage` whose subtype is `"init"`, with the names under `message.data.get("tools", [])`. The TypeScript equivalent is `message.tools.filter((name) => name.startsWith("mcp__"))`. Output reflects connected servers plus those with a cached tool list.

```python
import asyncio
from claude_agent_sdk import query, ClaudeAgentOptions, SystemMessage


async def main():
    options = ClaudeAgentOptions(
        mcp_servers={
            # your servers
        },
    )
    async for message in query(prompt="...", options=options):
        if isinstance(message, SystemMessage) and message.subtype == "init":
            mcp_tools = [t for t in message.data.get("tools", []) if t.startswith("mcp__")]
            print("Available MCP tools:", mcp_tools)


asyncio.run(main())
```